Rosa edits films and reviews cuts with directors through an app built on the Zoom Video SDK for Web. She plays clips from her desktop and wants the sound to come along and the picture tuned for moving footage.

Her developer passes options when starting the share with `stream.startShareScreen(canvas, options?)`. The `ScreenShareOption` interface has three fields, all optional booleans:

```typescript
interface ScreenShareOption {
  requestReadReceipt?: boolean;  // Request read receipt
  secondaryAudio?: boolean;      // Share with audio
  optimizedForVideo?: boolean;   // Optimize for video
}
```

`secondaryAudio` shares with audio, and `optimizedForVideo` optimizes the share for video, so those two answer Rosa's request. The third field, `requestReadReceipt`, requests a read receipt.

```typescript
await stream.startShareScreen(canvas, { secondaryAudio: true, optimizedForVideo: true });
```